**Zoom WebSockets: pull model and security**

In the comparison given by the Zoom plugin's `setup-zoom-websockets` skill for Claude, Zoom WebSockets follow a pull model, which means your application connects to Zoom. The connection is direct and no endpoint is exposed. Zoom webhooks follow a push model, in which Zoom connects to you, and the skill notes that they require endpoint validation and IP whitelisting as part of their security setup.